**How to recover when Claude Code can't read stored MCP credentials on a Mac**

Claude Code saves sign-ins for OAuth MCP servers in a credential store. When it can't read that store, the request is not run and you may see:

```text
Couldn't read the stored credentials for MCP server "<name>", so the request didn't run. If your Mac's keychain is locked, unlock it, then try again.
```

Your saved sign-ins are unchanged, so don't start by signing in again.

**1. Check the keychain.** In the shell session you launch Claude Code from, run `claude doctor` and look for a keychain warning.

- If a `macOS Keychain is not writable` warning suggests `security unlock-keychain`, or the shell has no `claude` command, run this in the same shell session:

```bash
security unlock-keychain ~/Library/Keychains/login.keychain-db
```

- If the warning says `Unlocking the Keychain won't help`, leave the command out and apply the fix the warning describes.
- If no keychain warning appears, leave the command out.

**2. Retry where the error appeared.** For `claude -p`, rerun the command. In an interactive session, reconnect the server from `/mcp` if it is shown as failed, then ask Claude to try again. A long-running Agent SDK application can call `reconnectMcpServer()` in TypeScript or `ClaudeSDKClient.reconnect_mcp_server()` in Python, or begin a new session.

**3. Sign in only if asked.** A server that now says it needs authentication has no sign-in that Claude Code can use. Run `/mcp` inside a Claude Code session, or `claude mcp login <name>` from the shell.